A teacher-facing tool writes differentiated worksheets through the Claude API, and its engineer has been asked for a one-page recommendation on paying for quicker output. Her draft has a guessed price and a guessed speedup.

The feature in question is fast mode, set with the `speed` field. Her guesses should give way to the Fast Mode documentation, which says what it speeds up, what the price multiplier applies to, and what it can't be combined with. That last item needs comparing with the features the tool already uses. Next she measures fast mode on actual worksheet requests, since seconds depend on the model, workload, traffic load, time of day and network. Its cost counts against the team's cost limit. The recommendation then shows, beside the fast mode result, what the changes that add no cost (an output shape, a lower effort level) deliver on their own.